**No call left without an answer**

A hotel concierge bot routes Claude's tool calls through a chain of `if` statements. A name that isn't in the chain falls through silently, and that call gets no result at all.

Anthropic's Python example of an async tool loop on the Messages API (where slow tools run in the background) gives each call in a response a first result. It matches on `call.name`, with cases for `run_tests`, `list_packages` and `wait`. A final wildcard case covers any other name with a `failed` result that repeats the name:

```python
for call in calls:
    match call.name:
        # cases for run_tests and list_packages go here
        case "wait":
            pass  # Answered after every new call has started
        case _:
            first_results.append(
                {
                    "type": "tool_result",
                    "tool_use_id": call.id,
                    "content": f"Unknown tool: {call.name}",
                    "status": "failed",
                }
            )
```

The concierge bot keeps the wildcard and swaps in its own tool names. `wait` has its own case, so it is never reported as unknown.